**Worked example: three tasks under a nonprofit's Claude policy**

A development coordinator works at a nonprofit that adopted Claude Academy's example AI use policy for its organization Claude account, on either the Team or Enterprise plan. That policy encourages everyday work in the account under two standing rules: nothing goes outside the organization until a person has reviewed it, and names and identifiers stay out when the task doesn't need them.

**Task 1: a donor acknowledgement.** Drafting and editing is encouraged, and acknowledgements are on the list alongside donor appeals, grant proposals and reports, newsletters, board memos and job postings. Donor data such as names and giving history is allowed within the policy, as most donor and client information is. A thank-you letter needs the donor's name and gift, so the coordinator includes both. The letter is leaving the organization, so she reads it over before sending it.

**Task 2: summarizing survey results.** Summarizing and analyzing is also encouraged, covering meeting notes, survey results, and research and policy scans. The summary is about themes across responses, so respondents' names add nothing. She removes that column before sharing the file with Claude.

**Task 3: meeting notes with a remark about a named person.** Summarizing the notes is encouraged, but she hesitates over one paragraph. She applies the test meant for doubtful cases, which requires no legal training: would she be comfortable if a colleague saw this in a shared project? She wouldn't, so her choices are to drop the paragraph or to strip the identifying details first. She drops it and asks Claude to summarize the rest.